Gareth maintains an internal help desk bot built on Claude on Amazon Bedrock. To tell whether Claude wants a function run, he searches its replies for phrases like "Let me find that information", which is fragile.

The Bedrock Converse API gives a direct signal. Claude's response includes a top-level `stopReason` field. When it equals `"tool_use"`, Claude wants to call a tool rather than just give a text response. That is the cue to extract the tool information from the `toolUse` part and execute the requested function. In Python:

```python
response = client.converse(**params)
if response["stopReason"] == "tool_use":
    parts = response["output"]["message"]["content"]
    # find the toolUse part, then run the requested function
```

Because the field is top-level, Gareth reads it from `response` itself and not from inside the message content. He can delete the phrase matching.